**Company-specific KPIs, revenue segments and adjusted metrics in Claude**

Core financials do not always answer an equity research question. A researcher may also need the key performance indicators (KPIs) particular to one company, a view of revenue by segment, or adjusted metrics. All three are available in Claude through the Fiscal.ai server, a connector on the Claude marketplace that provides them in addition to core financial data.